**Twenty seconds of API silence before the hint appears**

Twenty seconds of silence from the API is the threshold that Claude Code 2.1.185 set before showing a notice about a stalled response. Until that release the threshold was 10 seconds, and the notice said "No response from API · Retrying in …". The replacement text in 2.1.185 is "Waiting for API response · will retry in …". Claude Code's changelog calls this notice the stream-stall hint.